**Silence about a comment does not mean it is safe**

A member clearing an attestation on the claude.ai Security posture page may read a prompt that says nothing about a comment, even though a comment hidden from the organization is about to be deleted. After a loading failure, by contrast, the prompt normally includes "Clearing also deletes any comment that couldn't be loaded.", using "reason" for accepted risks on automatic or information-only controls. This is the usual behavior of the clear confirmation. It differs only for Accepted risk or Failed attestations on automatic controls marked as not in effect because the check passes.